**Q: My understanding is that each Lawve AI skill handles one kind of legal job. Correct? And which jobs?**

Yes. The Claude marketplace listing for the Lawve AI plugin says that every skill in its curated library covers a specific workflow. It names five examples: contract review, NDA analysis, GDPR compliance, legal drafting and jurisdiction-specific research. A skill in this library is a set of practitioner-authored instructions for that workflow. Because the skills are organized around particular workflows, you search the catalog for the one that fits the task in front of you. Someone analyzing an NDA, for example, would look for a skill on NDA analysis.